**I heard StubHub's support wait times fell by about half once it brought in Claude. Is that the right figure?**

The reported drop is larger than that. According to Anthropic's case study on StubHub, the live events ticket marketplace, customer wait times went from over 20 minutes to near-instant responses after the company adopted Claude for customer support. The case study lists this among its key results and states the new response time as "near-instant." It appears next to a second headline result, a reduction of over 30% in the cost of StubHub's customer service operations.